**`offline_access` added to a `billing:attribution` connection (Claude Platform Linked billing, beta)**

`offline_access` is a scope that an app can request alongside `billing:attribution` in Linked billing, the beta feature that bills Claude API requests to a customer's Claude organization. Requesting it for a connection that holds only `billing:attribution` is not an in-place upgrade. Once the customer approves, the code exchange ends the existing connection and its OAuth tokens, then makes a new connection with a new ID. Your app must save that connection ID and the OAuth tokens returned with it.